A marketing campaign ended, and Yuki, an operations developer at a furniture retailer, needs to take one account out of that campaign's workspace in the company's Anthropic organization. Her helper function passes the account's ID first to every membership call, and she assumed removal would follow the same pattern.

It does not. In the Anthropic TypeScript SDK, removing a service account from a workspace is the beta method `client.beta.organization.serviceAccounts.workspaces.remove(workspaceID, { ...params })`, and the workspace ID leads. `list` and `add` on the same resource are the ones that begin with the service account ID. The call goes to DELETE /v1/organizations/service_accounts/{service_account_id}/workspaces/{workspace_id} and returns a `WorkspaceRemoveResponse`.

```ts
const ws = client.beta.organization.serviceAccounts.workspaces;
await ws.list(serviceAccountID, { ...listParams }); // account ID first
await ws.remove(workspaceID, { ...removeParams });  // workspace ID first
```

The spread objects are each request's parameters, and `client` is the SDK client.